"Remove one install to make room" is the remedy when two clusters or first hosts of a Claude Enterprise MCP tunnel each use one of its two certificate authorities (CAs). Choose the install whose CA expired or expires first, and take out any hosts you added to it before removing it. If the other CA needs no replacement, add the install again and stop there. If it does need replacing, hold the install back until the procedure's last step is done, because a new CA would take the slot that the procedure needs.